Two tool names, `resolve-library-id` and `query-docs`, make up the whole tool list of one entry in the Claude marketplace.

```
resolve-library-id
query-docs
```

The entry that provides this pair is Context7, which carries the tagline "Up-to-date docs for LLMs and AI code editors" and supplies current code examples and documentation to a large language model.